Before it buys a regional chain of garden centers, a retail holding company must examine every lease, supplier deal and employment contract the chain has signed. Paralegals are reading them one by one, the bill is climbing, and the closing date is fixed. A developer on the deal team is asked whether software can shorten the queue.

This examination is due diligence, and it is one of three tasks where Claude's summarization is particularly valuable, alongside contract analysis and litigation discovery. Efficiency is crucial in all three, and large-scale review done manually is time-consuming and expensive. Claude can rapidly process and summarize vast amounts of legal documents, which significantly reduces the time and cost of review.

The developer has the deal lawyers list the details they need from each contract type, then sends each document to Claude with that list to get a summary back.